After the new company settings arrive, a mobile developer finds that Claude Code will not use the add-ons and tool connections he relied on last week. He asks whether something broke.

The settings are working as shipped. The HIPAA settings example in the anthropics/claude-code repository leaves three lists empty for the organization to fill with items it has reviewed:

- `allowedMcpServers` for MCP servers
- `strictKnownMarketplaces` for plugin marketplaces
- `allowedHttpHookUrls` for HTTP hook URLs

An empty `allowedMcpServers` or `strictKnownMarketplaces` list blocks everything of its kind, which accounts for what the developer sees. The README describes `allowedHttpHookUrls` differently: it is one of the lists that merge across scopes.

The remedy sits with the administrator, who adds each reviewed server, marketplace or URL to the matching list. The example's `managed-mcp.json`, if deployed, also turns MCP off.